Matter workspaces in the ip-legal plugin (Anthropic's claude-for-legal repository) are controlled by the `## Matter workspaces` part of the practice-level `CLAUDE.md`. The `cease-desist` skill checks the `Enabled` value there. When it is `✗`, the default for in-house users, the skill skips the matter machinery and works from practice-level context. When workspaces are enabled but no matter is active, Claude is told to ask: "Which matter is this for? Run `/ip-legal:matter-workspace switch <slug>` or say `practice-level`."